**Clicked all over the Workspaces page hunting for a way to assign an encryption key to one workspace. Wrong place? Claude Platform on AWS.**

The setting lives on the Claude Console's Data retention page, `platform.claude.com/data-controls/retention`. Use the dropdown menu at the top of that page to select the workspace, then choose the key under **Encryption key**. This attaches an AWS KMS key that has already been registered. If yours isn't registered yet, set the same dropdown to **Organization**, which displays the **Encryption keys** section, and register the key there with the Admin role. After that, switch the dropdown to the workspace and pick the key.